**Q: I just installed the Zoom plugin for Claude and my login isn't working. Is there something quick to go through before I start tearing my code apart?**

Yes. The partner-built Zoom plugin for Claude includes a checklist called the OAuth 5-Minute Preflight Runbook. It lives at `partner-built/zoom-plugin/skills/oauth/RUNBOOK.md` in the anthropics/knowledge-work-plugins GitHub repository. It is meant to be used before deep debugging, and its purpose is to catch common Zoom OAuth failures fast.

The checks cover the choice of OAuth flow, the authorize and token endpoints, the redirect URI, scopes and app type, and token lifecycle handling. After those come quick probes with copy/paste `curl` commands and a short decision tree that maps Zoom error codes to fixes.